A dated tool `type` on the Claude API, ending in `_YYYYMMDD` like `bash_20250124`, identifies one version of an Anthropic-provided tool. Anthropic issues a new date when the tool's behavior, schema or model support changes, and keeps older versions available so existing integrations continue to work. Supported models vary by tool and by tool version. For web search and code execution, the Models API lets code check whether a model accepts the tool.